The Schwab Advisor Services connector for Claude is described in its marketplace listing as a way for advisors to find answers, prepare for client conversations and stay on top of business activity more easily. Once Schwab Advisor Center® information is connected to Claude, an advisor asks questions in plain language. The listing presents this as an alternative to navigating multiple screens or reviewing accounts one at a time.